# Worked example: mapping an onboarding job to Zoom Contact Center endpoints

A developer must add a group of new agents to Zoom Contact Center, give them skills and attach them to a team. The Contact Center endpoint inventory in the Zoom plugin for Claude supplies the method, path and operation ID for each step, all under `https://api.zoom.us/v2`.

The developer first reviews the user templates with GET `/contact_center/users/templates` (`ListUserTemplates`). A new template would be created with POST on that path (`createAUserTemplate`), and an existing one is read, updated or deleted through GET, PATCH or DELETE `/contact_center/users/templates/{templateId}`.

Because there are several profiles to create, the batch operation `BatchCreateUsers` fits. Skills are then assigned per user with `assignSkills`, the agents join the team with `assignTeamAgents`, and the supervisor is added with `assignTeamSupervisors`:

```
POST /contact_center/users/batch
POST /contact_center/users/{userId}/skills
POST /contact_center/teams/{teamId}/agents
POST /contact_center/teams/{teamId}/supervisors
```

Verification uses GET. The path `/contact_center/users/{userId}/skills` lists one user's skills (`ListAUserSkills`), and `/contact_center/skills/{skillId}/users` lists the users of a given skill (`listSkillUsers`). On the team, GET on the `agents` and `supervisors` paths runs `listTeamAgents` and `listTeamSupervisors`.

Mistakes have matching corrections. A skill assigned in error is unassigned with DELETE `/contact_center/users/{userId}/skills/{skillId}` (`deleteASkill`). DELETE on the two team paths unassigns agents (`unassignTeamAgents`) or supervisors (`unassignTeamSupervisors`). Profiles are batch updated with PATCH `/contact_center/users` (`BatchUpdateUsers`) and batch deleted with DELETE `/contact_center/users` (`batchDeleteUsers`).